**Q: My understanding is that Clinical Trial Forecast's parameter table only documents what's in params.json, so a number buried in the code goes unlisted. True?**

That is mistaken. The `sim_finalize.md` prompt of this anthropics/life-sciences skill asks for `parameter_metadata.json` to cover every entry of `params.json` (parameters, failure modes, scenarios and design constants) and also every numeric constant hard-coded in `simulate.py` that affects the result. The file is keyed by parameter id, as `{ "<param_id>": {...} }`. Each entry carries `display_name`, `description`, `category`, `type`, `distribution` as implemented, `base_value`, `low` and `high` (the 90% interval or admissible range), `is_key`, `evidence`, `sensitivity` and `code_ref`. The prompt's example of a distribution string is "logit-normal, median 0.30, 90% 0.18-0.46".